The `session` skill of the law-student plugin in Anthropic's claude-for-legal repository saves its results when a study session ends, and the destination depends on whether a study plan exists. If `study-plan.yaml` exists, the results are appended to its `session_history`, following the schema defined in the `study-plan` skill. If it does not, they are written to:

```
~/.claude/plugins/config/claude-for-legal/law-student/session-history.yaml
```